"How would we know that an automated reviewer is finding real problems?" asks a staff engineer whose colleagues doubt comments written by a machine. Anthropic's approach, described by Deputy CISO Jason Clinton in his July 21, 2026 article "How Anthropic secures its AI-native software development lifecycle," is to require its review agents to write a proof that each finding is valid. The team gained confidence in the findings that way, and the share of pull requests (PRs) that get substantive review comments grew from 16% to 54%.

Clinton reported a second measure that looks back at real failures. Anthropic determined that approximately a third of the bugs behind past claude.ai incidents would have been caught by the automated processes it has since implemented. He noted that human code review, historically held as the standard, is not perfect either.